On-demand compaction cannot start in the middle of a tool exchange. In this Claude API beta (header `compact-2026-09-04`), a request with `"compaction": {"type": "summarize"}` asks Claude for a summary in place of a reply. When the last `assistant` turn ends in a tool call whose results have not been sent, the API rejects that request. Send the turn's tool results first and compact afterward.